A ticketing platform for concerts calls Claude from a dozen places in its PHP code. The team wants to log the HTTP status of each call, and pasting a log line beside every call site is getting tedious.

Middleware in the Anthropic PHP SDK fits here: it is your own code, run around every HTTP request the client sends. It comes in two forms. One is a callable that receives the request and `$next`, the closure that continues toward sending it. The other is an object whose class implements `Anthropic\Middleware`, with a `handle()` method of the same signature. The `middleware` request option takes either form.

A callable is enough for the logging job:

```php
$logStatus = function (RequestInterface $request, \Closure $next): ResponseInterface {
    $response = $next($request);
    error_log((string) $response->getStatusCode());
    return $response;
};

$client = new Client(requestOptions: ['middleware' => [$logStatus]]);
```

Both interfaces come from `Psr\Http\Message`.